High-dollar, unusual and period-end items carry specific risk characteristics, and risk-based SOX testing can pick them deliberately. Such picks are added as a supplement to a randomly selected sample, and the reasoning behind them has to be documented. The sox-testing skill, part of the Finance & Accounting plugin in Anthropic's anthropics/knowledge-work-plugins repository, calls this method targeted selection.